**Forum answer: "Which beta do I enable to inject state and tag a user on the Claude API?"**

> My TypeScript app runs a text adventure. I want to tell Claude mid-game that the inventory changed, and attach the player's profile to the call. Do I need beta access for these?

Neither needs it. Both go through the regular `client.messages.create` in the TypeScript SDK.

For the inventory, use a mid-conversation system message: an entry with `role: "system"` added to `messages`. Injected state like yours is a typical use, alongside mode switches such as `{ role: "system", content: "Terse mode enabled - keep responses under 40 words." }`. There is no beta header to send. What decides availability is the model, and an unsupported one rejects the call with a 400: `role 'system' is not supported on this model`.

Prefer this to rewriting the top-level `system` prompt every turn. The prompt stays untouched, which preserves the cached prefix, and the added line carries operator authority.

For the player, `client.userProfiles` is a non-beta namespace. Get a profile from `.create(...)`, `.retrieve(id)` or `.list()`, then pass its id as `user_profile_id`.

```typescript
const response = await client.messages.create({
  model: MODEL_ID, // must support mid-conversation system messages
  max_tokens: 16000,
  user_profile_id: profileId,
  system: [
    { type: "text", text: STABLE_SYSTEM, cache_control: { type: "ephemeral" } },
  ],
  messages: [
    ...history,
    { role: "user", content: userMessage },
    { role: "system", content: "Inventory: lantern, rope, brass key." },
  ],
});
```

Here the entry sits right after the newest user message and closes the array. Watch the position when the history changes: it cannot be `messages[0]`, and if anything follows it, the next entry has to be an `assistant` turn.